**Two base URLs under `claude.googleapis.com`**

Claude Models on Google Cloud (Anthropic managed) exposes two base URLs. The first names a project, the `global` location and a workspace, and it serves most Claude API endpoints:

```text
https://claude.googleapis.com/v1/projects/{project}/locations/global/workspaces/{workspace}/invoke
```

The second contains no workspace. It serves the organization-level routes under `/v1/organizations/`, the user profile routes under `/v1/user_profiles`, and the routes under `/v1/compliance/`:

```text
https://claude.googleapis.com/v1/projects/{project}/locations/global/claudeOrganization/invoke
```

In both, `{project}` stands for your Google Cloud project ID.